Several considerations shaped CircleCI's choice of model for Chunk, its autonomous maintenance agent. The team judged Claude the strongest general-purpose model available and concluded that Claude's security posture satisfied its enterprise requirements. Connecting to existing development tools carried no coordination overhead thanks to MCP integration. The main reason, however, was developer experience, meaning a clean and well-documented interface that allowed fast building, and that interface belonged to the Claude Agent SDK.